A willingness to decide, rather than stay neutral or send the question back to the user, is the trait Impel Chief of Staff Benjy Kest singled out in one model. By his account it absorbs the context and acts on what it thinks is the best path forward, and it is usually right. He also said smarter models require less babysitting and more often succeed on the first attempt even with less context, depending on how far users want to remain in the loop. The model he called "much more opinionated" was Claude Fable, and the version he named among Impel's frontier models was Fable 5.1.